# Agent Identity in the MCP Roadmap

The Model Context Protocol (MCP) roadmap last updated 2026-11-16 lists "Agent Identity and Enterprise-Ready Security" as priority area 3, followed by "Improved Primitives" (area 4) and "Improved SDK Developer Experience" (area 5). The roadmap records current thinking rather than firm commitments, so any item may shift, arrive in a different form or be deferred.

## The problem

MCP authorization assumes that a person with a browser is there at consent time. More and more often, the caller is an agent. It may be a cloud workload with its own identity, an agent acting for a user who isn't present, or an agent spawning sub-agents that should hold narrower authority than their parent. Existing MCP servers lean on pasted API keys and long-lived refresh tokens. The roadmap calls for a standardized way for servers to handle agent identities, and for continuing to improve security by adopting standards that already exist.

## The planned identity and delegation work

The Agent Identity Working Group, which is forming during this roadmap period, is assigned the agent identity and delegation deliverable. The aim is an opinionated way for agents to reach MCP servers through either their own identity or a user-delegated identity. The work focuses on three things:

- Workload Identity Federation
- The Identity Assertion JWT Authorization Grant (ID-JAG), which Enterprise-Managed Authorization uses
- RFC 8693 token exchange

This effort is to be coordinated with the IETF OAuth and WIMSE working groups.

## What is still open

Human-presence attestation would distinguish interactive clients from headless agents. It is not one of the listed deliverables. The topic is under discussion, along with other agent identity concerns, and may come into scope as the Working Group forms.